**What an EFS approval grants**

Enterprise Frontier Safeguards (EFS), a beta program that only Anthropic-approved companies can turn on, separates eligibility from use. On Claude Platform, Claude Platform on AWS and Claude Models on Google Cloud (Anthropic managed), a company applies in the Verification Portal, Anthropic's site for applying to programs. A successful application makes the company eligible and does nothing more. EFS stays off until two further things are done: the company accepts the EFS terms, and it sets up a workspace.